**Decision guide: early stops and flags in the /written-consent skill**

The `/written-consent` skill in Anthropic's claude-for-legal corporate-legal plugin drafts unanimous written consents (UWCs), used for board or committee approval without a meeting. Several early checks determine how a request proceeds. The practice profile mentioned below is `~/.claude/plugins/config/claude-for-legal/corporate-legal/CLAUDE.md`.

**Is a consents repository configured, or has a seed consent been provided?**
A seed is a prior consent uploaded in the session, or one referenced in the profile's Consent format section with extracted resolution, recital and authorisation language. If either a repository or a seed exists, the no-precedent stop does not apply. If neither does, Claude is instructed to halt before drafting. It may not begin Step 1 intake, fall back on a generic template, or "get started" with a filler format.

**Stopped: which exit fits?**
- If you have any recent UWC from this company, paste or upload it. The category does not matter, since only the format is taken from it, not the substance.
- If you will rework the resolution language, recital style and authorisation block by hand before circulating, say "draft from a generic template anyway — I'll adjust the formalities myself". The skill requires this to be said explicitly and will not infer it.

**Does the profile reserve certain actions for a meeting?**
When the written-consent scope says some actions need a meeting rather than a consent, Claude is to raise that during intake, while asking about signatories.

**Does a director have a material interest in the action?**
If so, the skill calls for a flag. It says the director may still be able to sign, depending on state law and the nature of the conflict. The consent should disclose the conflict, and the user should confirm.